Before recommending a small vendor to a corporate client, a consultant wants evidence that big companies already rely on it. For Advolve, a small AI-native company that automates digital marketing with Claude, co-founder João Sobreira named two references. "We're trusted by some of the largest companies in Brazil, such as iFood and Cogna, validating our impact and scalability," he said. Anthropic's case study on Advolve adds that the system's effectiveness has attracted major enterprise clients. The consultant can therefore cite iFood and Cogna as examples Sobreira gave of large Brazilian companies that trust Advolve, noting that the description of their trust, and what it validates, is his.